You.com's coding assistance feature is powered by Claude and serves developers in three ways: generating code, debugging and explaining complex algorithms. Anthropic's customer story on the company also describes You.com's interface, which allows users either to upload files or to conduct searches. In return they receive synthesized responses drawn from multiple sources.